A clinical project manager searches a draft protocol for the number of days a site has to flag an unexpected problem and finds only angle brackets where the number should be.

That is how the NIH/FDA protocol template in Anthropic's clinical-trial-protocol skill (anthropics/healthcare repository) is written. The example timeline in Section 8.4.2 has one line for unanticipated problems (UPs) that are serious adverse events (SAEs) and a separate line for any other UP. Both are reported to the Institutional Review Board (IRB) and to the Data Coordinating Center (DCC)/study sponsor, and both clocks start when the investigator becomes aware.

Neither line gives a figure. Each carries the placeholder `<insert timeline in accordance with policy>`, and angle brackets in the template's example text mark where specific information must be inserted. The manager fills in each of the two limits from the applicable policy.